Receiving the camera feed of one specific participant became possible in Zoom Realtime Media Streams (RTMS) with the March 2026 protocol changes, says the zoom-rtms skill in the partner-built Zoom plugin of the anthropics/knowledge-work-plugins repository. The mode covers one person at a time, so sending another `VIDEO_SUBSCRIPTION_REQ` replaces whoever was selected before. A backend turns it on by setting `data_opt` to `VIDEO_SINGLE_INDIVIDUAL_STREAM`.